Claude's results on a coding task improve as it gets more context, so pointing it at the relevant file is worth the effort. Suppose you are working in the Claude desktop app's Code tab and want Claude Code to consider one particular file in your project while it handles a request. You bring that file into the conversation from the prompt box by writing its name after an at sign, in the form `@filename`.